**Q: Which thinking setting suits a long-running agent that chains lots of tool calls, and which models accept it?**

Use adaptive thinking. It is the recommended mode for agentic work such as multistep tool use, complex coding and long-horizon agent loops. Claude 4.6 and later models support it, and so does Claude Mythos Preview. In a Claude API request, the setting is:

```
thinking: {type: "adaptive"}
```

With adaptive thinking, Claude itself determines when to think and how much reasoning a request needs. On these models it reasons more when the query is more complex, and it also reasons more at higher levels of the `effort` parameter, which guides thinking depth.